**Exact values in applying-brand-guidelines**

`applying-brand-guidelines`, an example skill in Anthropic's claude-cookbooks repository, states its sample brand in precise values. Colors are hex codes, most paired with RGB values and each tied to a use: Acme Blue, #0066CC (RGB: 0, 102, 204), is for headers and primary buttons, and Error Red, #DC3545, marks negative values. The font family is Segoe UI with the fallbacks system-ui, -apple-system and sans-serif. A hierarchy of H1, H2, H3, body and caption gives each level a point size, weight and color. Logo rules fix position, size and clear space.